**`keep-coding-instructions` in a Claude Code output style**

`keep-coding-instructions: true` is a frontmatter setting for a custom output style, a markdown file of instructions that changes Claude's role, tone, and format. Without it, the style omits the `claude_code` preset's software engineering instructions and uses its own. With it, those instructions stay and the style's text is layered on top. The engineering instructions exist only in Claude Code's full system prompt, so the setting does nothing in a session on the shorter system prompt. Setting `CLAUDE_CODE_SIMPLE_SYSTEM_PROMPT` to `0` selects the full prompt on any model.

```markdown
---
name: Code Reviewer
keep-coding-instructions: true
---
```